**`stop_reason` `"compaction"` as the swap condition**

`stop_reason` equal to `"compaction"` is the condition for swapping a summary into the history, and background compaction (a Messages API beta on select models) tests it the same way the regular compaction loop does. In this Python SDK snippet, `summary` is the compaction response and `sent` is the number of messages the compaction request held:

```python
if summary.stop_reason == "compaction":
    history[:sent] = [{"role": "assistant", "content": summary.content}]
```

When the response has no compaction block, the assignment is skipped and `history` keeps all its messages.